**Retrospective, research and prediction: three kinds of statement in Anthropic's 2026 Agentic Coding Trends Report**

The foreword of Anthropic's 2026 Agentic Coding Trends Report, "From assistance to collaboration," mixes statements of different standing. Comparing them shows what each rests on.

**The retrospective statement.** Looking back, the foreword says that 2025 was when coding agents went from experimental tools to production systems that shipped real features to real customers. This is Anthropic's description of a year already past.

**The research finding.** The percentages in the foreword come from Anthropic's Societal Impacts team. That research found AI in use in roughly 60% of developers' work, while the share of tasks developers said they could "fully delegate" was only 0-20%. The delegation range is what developers themselves reported.

**The predictions.** The eight trends that Anthropic predicted would define agentic coding in 2026 have a different basis: they were inspired by Anthropic's experiences working with customers. The report says they reflect what Anthropic was seeing with those customers, that they are not certainties, and that they are offered as a framework for thinking about the year ahead.

The predictions are themselves sorted into three categories, which differ in what they address:

- **Foundation trends** are those Anthropic believes will reshape how development work happens.
- **Capability trends** look to expand what agents can accomplish.
- **Impact trends** are those Anthropic anticipates will affect business outcomes and organizational structures.

The wording of these categories, with verbs such as "believe" and "anticipate," marks them as expectations, whereas the 2025 account is stated as something that occurred.